Rock climbers log their training sessions in an iOS app, and the person who built it wants Claude to turn each log into a short recap. He plans a macOS version too. His draft design adds a relay server whose only purpose is to hold a secret and pass messages along.

Claude Platform has an authentication method for this case. App Attest lets an iOS or macOS app call Claude straight from the device, and the developer registers the app to use it. The app receives a short-lived access token for one workspace in his organization, so he has no key to create, copy, or rotate.

Its reach is limited to Messages and token counting in that workspace. It is also specific to iOS and macOS apps. A web version of the climbing log would call the Claude API from his own back end.